A sticky note from a departing colleague says only `context-management-2025-06-27`, and the developer inheriting a travel-itinerary assistant can't tell where in the Python code that string belongs.

It is the beta header for context editing, a beta feature of the Claude API. The header begins with "context-management" even though the feature is called context editing. In the Anthropic Python SDK, the string is an entry in the `betas` list, and the request is made through the client's `beta` property, meaning `client.beta.messages.create` rather than `client.messages.create`. The remaining arguments are the familiar ones: `model`, `max_tokens` and `messages`.

```python
from anthropic import Anthropic

client = Anthropic()

response = client.beta.messages.create(
    model="claude-opus-5-6",
    max_tokens=1024,
    messages=[{"role": "user", "content": "Hello, Claude"}],
    betas=["context-management-2025-06-27"],
)
```